Zoom Contact Center Voice support is one of the March 2026 protocol changes to Zoom Realtime Media Streams (RTMS), as listed by the zoom-rtms skill in the partner-built Zoom plugin of the GitHub repository anthropics/knowledge-work-plugins. RTMS is Zoom's WebSocket-based pipeline that delivers live media to a backend without a participant bot. With this change, the skill reports, RTMS was extended to cover Contact Center Voice audio and transcript scenarios.